Retries and duplicates mean a Zoom Rivet event handler may see the same event more than once, so handlers should be idempotent: running one twice on a single event should leave the same result as running it once. An integration meant to be long-lived should also persist its OAuth tokens and state. Both recommendations for `@zoom/rivet` apps are part of the Rivet SDK 5-Minute Preflight Runbook in the partner-built Zoom plugin of Anthropic's `anthropics/knowledge-work-plugins` repository.